**Reading a memory store's ARN on Amazon Bedrock**

A Claude memory store on Amazon Bedrock can have its own ARN, an unchanging string of up to 512 characters that refers to the store and should not be mistaken for an IAM role's ARN. Some stores are created without one, so code reading it needs to handle null. The beta List Memory Stores (Amazon Bedrock) endpoint reports this value on each item in the field `resource_arn`.